**Code review: a TypeScript monitor for an hourly deployment**

The change under review watches an hourly scheduled deployment in Claude Managed Agents (beta, `managed-agents-2026-04-01`). Such a deployment creates an agent session at each cron firing, and every attempt is logged as a deployment run. The pull request description says the monitor will page someone if no run has appeared two minutes after a time listed in `schedule.upcoming_runs_at`. It also includes this failure report:

```typescript
for await (const run of client.beta.deploymentRuns.list({
  deployment_id: deployment.id,
  has_error: true,
})) {
  console.log(run.created_at, run.error?.type, run.error?.message);
}
```

**The listing code: approved.** The TypeScript SDK names the resource `deploymentRuns`, while Python calls it `client.beta.deployment_runs`. The `has_error: true` filter restricts results to failures, matching `GET /v1/deployment_runs?deployment_id=...&has_error=true` over raw HTTP.

**The two-minute alarm: change requested.** `upcoming_runs_at` shows the schedule as configured, not the moment of execution. The platform jitters firings to distribute load by as much as 15% of the gap between runs, with that allowance floored at 5 seconds and capped at 9 minutes. An hourly deployment can be 9 minutes late while working correctly, so this alarm can page on healthy runs. Set the threshold beyond 9 minutes.

**Suggestion: log more of the record.** A run object has these fields: `type` (`"deployment_run"`), `id`, `deployment_id`, `trigger_context`, `session_id`, `error`, `agent` and `created_at`. Two would help whoever is on call. `trigger_context` looks like `{"type": "schedule", "scheduled_at": "2026-05-09T00:00:00Z"}` and identifies the scheduled occurrence. `agent` holds `type`, `id` and `version`, showing which agent version the attempt used.